**Decision guide: summary or provision trace in amendment-history**

The amendment-history skill in Anthropic's `commercial-legal` plugin (claude-for-legal repository) is meant for requests such as "show me the amendment history", "what changed in this contract over time", "where's the latest [clause]" and "how has [provision] evolved", and for uploads of multiple versions of one agreement. It directs Claude to pick a mode by parsing the request and not to ask which mode unless the request is genuinely ambiguous.

**Is no provision mentioned?** Claude should run Mode 1, a summary of all changes. "What changed", "summarize amendments" and "what does this contract look like now" fall here.

**Is a clause or topic named?** Claude should go to Mode 2, a provision trace. Examples are "where's the [clause]", "how did [term] change" and "find the indemnity". Everyday terms map to provisions as follows:

| User's word | Provision |
|---|---|
| "indemnity", "indemnification" | indemnification section |
| "liability", "liability cap" | limitation of liability |
| "termination" | term and termination |
| "data", "privacy", "DPA" | data protection provisions |
| "IP", "intellectual property" | IP ownership and licenses |
| "price", "fees", "payment" | payment terms |
| "auto-renewal", "renewal" | renewal mechanics |

**Does the term fit more than one provision?** The instruction is to list the candidates and ask: "I found [N] provisions related to [term] — [list them]. Which one?"

**Could the request be either mode?** One question is allowed: "Summary of all changes across the contract, or trace a specific provision — like indemnity, liability, or termination?"